A corporate trainer has a 140-slide onboarding deck and is thinking of merging it with another course, which would bring it to 230 slides. She plans to have Claude edit it and asks whether length matters.

It does. For PowerPoint, Claude for M365 gives directional bands based on slide count. A deck under 100 slides works well. From 100 to 199 slides the risk is higher, so requests should be narrower. At 200 or more slides, use is at your own risk. The risk is that a session ends with a step that never finished, as happens with an Office crash, force quit, or reload.

Her current deck calls for narrow requests, made one step at a time. The merged deck would land in the highest band. These bands are guides, not sharp thresholds.